After a long drafting session, a research coordinator has to stop and hand the work to a colleague tomorrow. How will either of them know that the treatment and withdrawal chapters were saved and recorded as done?

Step 3 (Intervention Details) of the clinical-trial-protocol skill in Anthropic's anthropics/healthcare repository closes with quality checks on exactly this. Claude is told to confirm that the content was appended successfully to the existing protocol draft, that the protocol metadata was updated correctly, and that the total protocol now contains Sections 1-7. Sections 1-5 come from Step 2, and Step 3 writes Sections 6-7 to `waypoints/03_protocol_intervention.md`. The metadata is a tracking file, `waypoints/02_protocol_metadata.json`, where the colleague should find these values:

```json
{
  "protocol_status": "intervention_complete",
  "step_3_status": "completed"
}
```

The skill's README says interrupted workflows can continue from any step.